**Four document formats, four download routines?**

*Our tool will have Claude produce decks, workbooks, PDFs and Word reports through Agent Skills. Do I need a different retrieval method for each format?*

One routine covers them all. Whether an Agent Skill creates an Excel, PowerPoint, PDF or Word document, you must download it through the Files API. Skills create their files during code execution, and the Claude Messages API response identifies each created file with a `file_id`. Those IDs sit inside the code-execution tool result blocks of the response.

Collect the IDs, then request the content for each one. In the Python SDK that call is `client.files.download(file_id=file_id)`. After that you can save the file locally or process it however your tool needs.